**The server rule for MCP tunnel routes**

The server rule limits what a route, a named link from the tunnel stack to an internal URL, may lead to in a Claude Enterprise MCP tunnel. Allowed targets are MCP servers that require OAuth and, if sign-in needs it, the authorization server that they use. Sign-in needs a route to the authorization server in two situations: that server is inside your network, or its source-IP allowlist blocks Anthropic. An MCP server without an OAuth requirement doesn't qualify for a route.